**Does scripting credential creation give the same result as the Console?**

*We've been clicking through the Console to add API keys for Claude Managed Agents and are moving that to API calls. I assume leaving optional fields out reproduces what the form did.*

For `injection_location` it doesn't. That field on an `environment_variable` vault credential picks whether the secret is substituted into request headers, the body, or both, and its default depends on the creation route:

| Created through | Default |
|---|---|
| Console | Header only |
| API, field omitted entirely | Header and body both enabled |

A script that omits the field yields credentials with wider substitution than your Console ones had. To match the Console default, include `"injection_location": {"header": true}` inside `auth`. On create, the omitted `body` field then defaults to `false`.